**People keep telling me to "give Claude context." Isn't context just the message I type?**

Your message is only one part of it. In a Claude chat, context means everything Claude reads before it replies, and that has three components: the message you just sent, the rest of the conversation so far, and any files you have attached to the chat.

So if you described your research area several turns ago, or attached a protocol at the start, that material is part of what Claude reads when it answers your latest question. Claude Academy's AI Fluency for Scientists (beta) course uses this definition and stresses that Claude reads all of it, the entire conversation and attachments included, before responding.